When a member signs in to Microsoft through Claude Desktop, the app asks for Microsoft Graph delegated permissions, meaning rights to act for that member within what they can already do. An administrator chooses them, and the selection cannot be empty. Choosing a permission is half the job, since the Microsoft Entra app registration has to carry and approve the same one. In Claude for Government, the selection is made in the **Access** picker on the Config page's **Microsoft 365** connector card.